**Q: The computer-use-best-practices agent from Anthropic's claude-quickstarts clicked something odd in yesterday's run. How can I see what the model was looking at and thinking?**

Open the trajectory viewer, the quickstart's Streamlit app for recorded runs:

```bash
python -m streamlit run dev_ui/trajectory_viewer/app.py
```

A browser tab opens with every run listed in the sidebar, newest first. Select one and the main pane renders it as a chat transcript: user messages, collapsible assistant thinking, assistant text, each tool call as a code block, and each tool result as an expanded panel with its text output and screenshot inline. The README calls the viewer the easiest way to inspect what the model actually saw and decided after the fact.